**Q: Why would the Claude Managed Agents reference custom tool loop exit instantly? I start it in Python, send my prompt right after, and nothing gets handled.**

The order is reversed. On start, the reference custom tool loop (the `async` pattern for the beta sessions API) reads the session history, and it ends at once if the last turn there is over. If you launch it before sending your prompt and the previous turn has finished, it sees that completed turn and quits. Send the `user.message` event first, then start the loop.

The simple synchronous streaming loop works the opposite way. There you open `client.beta.sessions.events.stream(session.id)` first and send the `user.message` afterwards. Code ported from the simple loop needs those two steps swapped.